An internal tool meant only for people in your Claude Console organization can go live with Sign in with Claude (beta) without being reviewed. The trade-off is reach: the OAuth app displays **Active**, yet anyone who isn't a member of the organization is kept out. To set it up, open the app's **Settings** tab in the Console, pick your organization, and save; the control that holds this choice is **Who can link**.